**`initial_events.user_message.content`**

In the `anthropic_beta_deployment` data source of the Anthropic Terraform provider, `initial_events.user_message.content` is a read-only array of content blocks for the user message. That message is among the initial events, which are sent to each session immediately after it is created. The block schema has three attributes: `document`, `image` and `text`.

```text
initial_events.user_message.content.document
initial_events.user_message.content.image
initial_events.user_message.content.text
```